**Proving which MCP server sent a webhook**

A gateway that wants to accept webhooks only from known MCP servers, or to remain protected after a shared HMAC secret has leaked, can check the sender's identity cryptographically. SEP-3415, the MCP Events extension created 2026-10-05, allows this as an optional server identity feature: the server signs its deliveries and its verification POSTs with an ed25519 key in addition to the usual `v1,` HMAC. Servers are not obliged to do so, and a receiver with no identity policy simply skips the extra value. This second signature carries the Standard Webhooks prefix `v1a,`.